The Android versioning and compatibility reference belongs to the Meeting SDK skill of the Zoom plugin, a Claude plugin kept under `partner-built/zoom-plugin` in the anthropics/knowledge-work-plugins repository. It records `v6.7.5.37500` as the observed version of the local Zoom Meeting SDK for Android package. For documentation, its baseline is the Meeting SDK Android docs tree that was current when those docs were crawled.